**Q: My coworker's TypeScript agent passes its system prompt as a list of strings. I'm on the Python Agent SDK. Can I do the same to get better caching?**

No, that array form belongs to the TypeScript Claude Agent SDK only. In TypeScript, a custom `systemPrompt` can be an array of strings with the `SYSTEM_PROMPT_DYNAMIC_BOUNDARY` marker placed between the static instructions and the per-request text, which lets the static part stay cached:

```typescript
systemPrompt: [instructions, SYSTEM_PROMPT_DYNAMIC_BOUNDARY, ticketContext]
```

Python's `system_prompt` doesn't accept this form. Your coworker's split also has a version condition: outside the Claude API and Claude Platform on AWS, or when pre-release capabilities are off, it needs Claude Code v2.1.334 or later, which the TypeScript SDK bundles from v0.3.334.